# Same laptop session, four organizations: a Compliance API comparison

Picture one event repeated at four companies: an employee runs a Claude Code session on a laptop. Anthropic's Compliance API calls this a local session, meaning one that takes place on the user's machine in an app such as Cowork or Claude Code. The Compliance API has its own retention model, separate from the legacy zero data retention (Legacy ZDR) and HIPAA arrangements, and the outcome varies by organization.

| Organization's situation | Outcome for the local transcript |
|---|---|
| No finite custom retention period set | Stored for 6 years, the default |
| Finite custom conversation retention period set in claude.ai | Stored for that period instead |
| ZDR in effect for the session | Not captured |
| HIPAA readiness enabled | Captured and stored for 30 days |

The last row carries a scope limit. With HIPAA readiness enabled, the Compliance API captures Cowork and Claude Code local sessions only.

Change the event and a different rule takes over. Had the employee worked in Cowork in the cloud or Claude Tag, the record would be a remote session transcript, a type that has no default retention period.

A chat, file or project in claude.ai follows the organization's retention policy, unless a user deletes it earlier. That policy lives in claude.ai on the **Data and privacy** page under **Organization settings**, and it is the same setting that appears in the second row of the table.

The Activity Feed is simpler than any of these, since it retains its data for 6 years.